A reply to a vendor that could bind the company, waive something or influence a negotiation still under way should be escalated instead of sent from a template. The same holds when the vendor threatens litigation or termination, when a dispute or potential breach is involved, or when the question reaches past contract terms into regulatory compliance. These five conditions are the vendor question escalation triggers that Anthropic's Legal Productivity Plugin defines in its legal-response skill, invoked as `/legal-response`.